**When part of a Claude Tag settings page is locked**

A channel member who cannot change what they need in Claude Tag should take the request to the person who manages Claude Tag for that channel. One item on the channel settings page is always beyond ordinary members to add, even though the page lists it: the right to add it is reserved for admins and channel managers. That item is the channel's connections.